### First move for the engineer

*Paged for a compromised MCP tunnel (Claude Enterprise). I run the stack. What do I do in the first moments?*

Save the logs to `~/tunnel-logs.txt`, and spend 1 minute at most on it. Give each further install or project its own file name.

These files can hold sensitive data, so copy each one to a safe system. The copy ranks below stopping the stack, though. The stack gets stopped as soon as the Owner has archived the tunnel, and not before. If copying would delay that stop, run the stop commands first and copy the log files afterward.